Claude Fable 5.2 has the highest base price in the current Claude lineup: $8 per million input tokens and $40 per million output tokens. On the Claude API its effort parameter defaults to `high`, the same default as the legacy Claude Opus 4.8. Adaptive thinking, where the model decides how much to think and effort steers it, is always on for Claude Fable 5.2. The context window is 1M tokens and max output is 128K tokens.